The `/v1/files` endpoint on Claude Platform accepts an upload when cURL posts a form to it with `-F "file=@path/to/file.txt"`. Two headers accompany the form: `x-api-key` and `anthropic-version: 2026-10-21`. The common header set used for Claude Managed Agents calls is not applied here, so the upload carries neither `Content-Type: application/json` nor `anthropic-beta`.

```bash
curl -X POST https://api.anthropic.com/v1/files \
  -H "x-api-key: $ANTHROPIC_API_KEY" \
  -H "anthropic-version: 2026-10-21" \
  -F "file=@path/to/file.txt"
```